# The life of a schema in structured outputs

A JSON schema is a description of the shape that a piece of JSON must have. In structured outputs, a Claude Platform feature, the developer supplies such a schema as part of the request, and Claude's response follows it. Tracing one schema from start to finish shows how the feature works and what it keeps.

**Where the schema is written.** Developers using the Anthropic Python SDK can express the shape as a Pydantic model. For customer feedback it may be as short as this:

```python
from pydantic import BaseModel


class Classification(BaseModel):
    category: str
    confidence: float
    tags: list[str]
    sentiment: str
```

Each line names one thing Claude returns. `category` and `sentiment` are strings, `confidence` is a floating-point score, and `tags` is a list of strings.

**What is retained.** Structured outputs have qualified eligibility for zero data retention (ZDR), and restrictions apply to Covered Models. The prompt, which here would hold the customer's feedback, is not stored. Claude's output, the filled-in classification, is not stored either. The JSON schema is the only item cached, and it stays cached for up to 24 hours since last use. The period is counted from the most recent use of the schema.

**A second feature on the same path.** Strict tool use, which is turned on by setting `strict: true` on a tool, runs through the same grammar pipeline as structured outputs. It therefore carries identical terms: qualified ZDR eligibility with restrictions for Covered Models, no storage of prompts or outputs, and caching of the JSON schema alone for up to 24 hours since last use.